"Who actually decides which edits stay in?" A procurement lead asked this before letting her team use AI on supplier agreements. She had signed off on enough contracts to want the final call on every clause, and she did not want to hunt through forty pages to find what had been changed.

With Claude for Word, the decision stays with the user. When Claude edits a counterparty's markup in tracked changes mode, its edits come back as tracked changes, also called redlines, and Claude for Word gathers them in a single list. The person reviewing goes through that list and accepts or rejects each change individually. For the procurement lead, this means reading the listed redlines on a supplier agreement and deciding on them one by one herself. The behavior was announced in the Claude changelog on December 16, 2026.